How long a conversation lasts in the new unified Claude experience (Enterprise plans) depends on whether the organization has chosen a retention period. Without one, the conversation stays until its member deletes it. With one, the clock runs from the latest activity, whether that happened in the conversation itself or in a cloud session Claude launched from it. The period, which can't be shorter than 30 days, comes from the custom data retention setting in Organization settings, which governs projects and artifacts as well.